**The Phished Connector for Claude**

Phished is one of the connectors listed in the Claude Marketplace on claude.com. Its listing sums up the offer in one line: "Phished's entire ZIR app at your fingertips directly in Claude." An "Add to Claude" link appears on the same page.

The connection runs through the Phished MCP server, the component that links Claude to a user's Phished tenant, meaning that user's own Phished environment. Once connected, the user can control the tenant directly. Phished's listing says that the server provides access to all endpoints in the Phished API, and that this basically allows Phished to be controlled from a local Claude instance.

The connector presents its operations as named tools, and each name joins a verb to the kind of object it acts on. One group of tools builds the people and the organizational structure of a tenant. Administrators are added with `create-administrator` and recipients with `create-recipient`. Departments and locations come from `create-department` and `create-location`, while `create-target-list` produces a target list.

A second group creates simulation and branding content. For a simulation template the tool is `create-simulation-template`, and for a landing page it is `create-landing-page`. The remaining two in this group are `create-email-branding-template`, which makes an email branding template, and `create-button-response`, which makes a button response.